An engineering director, Karim, receives a summary saying his team's incident assistant cleared its test on seven old outages. He asks how much weight the percentage deserves.

According to the `oncall-setup` skill in Anthropic's oncall-kit, it deserves little. The Phase 3 (Validate) gate passes when at least 70% of replayed diagnoses are ✅ correct or ⚠️ partially correct and zero are 🚫 harmful. The skill tells Claude to present that percentage as a smoke test, not statistics, because with 5–10 held-out incidents one grade swings about 14 points. The real content of the gate is the per-incident review of every wrong or harmful grade and its proposed diff. The real quantitative gate is the later shadow period, when diagnoses post to a review channel or thread and evidence actually accumulates. On a pass, Claude asks to proceed.